# Quick reference card: the session-creation chain in the Anthropic Rust SDK

This card covers Claude Managed Agents (beta) in Rust. It assumes a `client` and two stored IDs: one for an agent and one for an environment, both created earlier.

| Position | Call | Purpose |
|---|---|---|
| 1 | `SessionCreateParams::builder()` | Starts the builder. |
| 2 | `.agent(&agent_id)` | Names the existing agent. |
| 3 | `.environment_id(&environment_id)` | Names the existing environment. |
| 4 | `.build()` | Ends the builder stage. |
| 5 | `.async_tools(...)`, `.budget(...)` | Add the extra settings. |
| 6 | `client.beta().sessions().create(params).await?` | Creates the session. |

The step that is easy to misplace is `.build()`. It comes before the extra settings, so the chain continues after it.

```rust
use anthropic::types::beta::sessions::{
    BetaManagedAgentsBudget, BetaManagedAgentsSessionAsyncToolsParams, SessionCreateParams,
};
use anthropic::types::beta::{BetaCurrency, BetaMonetaryAmount};

// Cents: 1000 is $10.00.
let cap = BetaMonetaryAmount::builder().amount("1000").currency(BetaCurrency::Usd).build();
let params = SessionCreateParams::builder()
    .agent(&agent_id)
    .environment_id(&environment_id)
    .build()
    .async_tools(BetaManagedAgentsSessionAsyncToolsParams::enabled())
    .budget(BetaManagedAgentsBudget::limit(cap));
let session = client.beta().sessions().create(params).await?;
```

**Imports.** Two paths are needed. The three session types come from `anthropic::types::beta::sessions`, while the two money types come from one level up, `anthropic::types::beta`.

**Async tools.** They are turned on inside the creation parameters, before `params` goes to `create`.

**Budget.** The amount is a string of cents, and a session cannot receive a budget after it exists.

**The call.** `create` is async and lives in the beta namespace, which adds its own beta header. On cloud platforms, only the `platforms::aws` and `platforms::google_cloud` clients offer it.